The work stop endpoint of self-hosted Claude Managed Agents (beta, header `managed-agents-2026-04-01`) is `POST /v1/environments/{environment_id}/work/{work_id}/stop`. It targets one session, identified by its work item in the environment's queue, and asks the worker running that session to shut it down. Without the force option the shutdown is graceful. The item first shows `stopping`. At its next lease heartbeat the worker notices the request, cancels whatever tool calls the session has in flight, and confirms the shutdown. Only then does the item change to `stopped`.